**The `github-actions` example issuer**

`github-actions` is the `name` of the federation issuer in the example response of the Claude API's Get Federation Issuer endpoint. A federation issuer is a registered external OIDC identity provider, and this one has the `issuer_url` `https://token.actions.githubusercontent.com`. The two fields appear as:

```json
"issuer_url": "https://token.actions.githubusercontent.com",
"name": "github-actions"
```

For any federation issuer, `issuer_url` must match the JWT `iss` claim exactly.